**Q: What should the pages from Anthropic's small-business plugin look like? Slick, like a marketing site?**

The opposite. The plugin's artifact style guide, `small-business/shared/artifact-style.md`, treats the HTML pages its skills produce as back-office tools for a small business owner. Its examples are a call sheet, a cash snapshot and a reorder list. It says the point is not decoration and that polished and legible beats flashy. Three things are ruled out by name: hero banners, marketing gradients and giant mission statements. The guide compresses the whole look into one line: "A ledger, not a landing page."